A release manager at a tutoring startup is about to approve a build of the company's Flutter video app. The developer copied several method names from notes written months earlier, and the manager wonders whether they can still be trusted.

The Video SDK Flutter preflight runbook, part of the Zoom plugin in the anthropics/knowledge-work-plugins repository on GitHub, warns about this risk: SDK and API names can drift by version. It says to validate current names against the docs or raw docs before release.

The runbook lists where to look. The official docs are at https://developers.zoom.us/docs/video-sdk/flutter/ and https://marketplacefront.zoom.us/sdk/custom/flutter/index.html. The raw docs in the repo are at `raw-docs/developers.zoom.us/docs/video-sdk/flutter/` and `raw-docs/marketplacefront.zoom.us/sdk/video-sdk/flutter/`. The manager can ask the developer to compare each name with these before approving.